**Questions and Answers: Four Regulations Cited for Unanticipated Problem Reporting**

The answers below report how the NIH/FDA protocol template in Anthropic's clinical-trial-protocol skill describes each provision of the Code of Federal Regulations (CFR).

**What must an investigator do on learning of an unanticipated adverse device effect?**
The example text for device protocols cites 21 CFR 812.150(a)(1). The investigator reports the effect to the sponsor and to the reviewing Institutional Review Board (IRB) as soon as possible. The outer limit is 10 working days after the investigator first learns of it.

**What does the sponsor owe in return?**
A sponsor who evaluates such an effect under 812.46(b) has 10 working days, from first receiving notice of the effect, to report the results. They go to the Food and Drug Administration (FDA), all reviewing IRBs, and participating investigators. Afterward the sponsor submits additional reports on the effect as the FDA requests. The citation is 21 CFR 812.150(b)(1).

**Which institutions need written reporting procedures?**
Those engaged in human subjects research conducted or supported by the Department of Health and Human Services (DHHS) need them. Under 45 CFR 46.103(b)(5), the procedures must ensure that any unanticipated problem involving risks to subjects or others is promptly reported to the IRB, appropriate institutional officials, and any supporting department or agency head.

**When does the Office for Human Research Protections (OHRP) receive a report?**
For research covered by an assurance that OHRP has approved for federal wide use, DHHS regulations at 45 CFR 46.103(a) require institutions to promptly report any unanticipated problems to OHRP.

**How do the two pairs differ?**
As the template cites them, the 45 CFR provisions place duties on institutions and call for prompt reporting. The 21 CFR 812 provisions place duties on investigators and sponsors in device investigations and give a limit in working days.